A university's IT lead, Tobias, sees library staff copying wiki pages into Claude by hand and admissions staff uploading files from the shared drive one at a time. He wants to remove the pasting but does not know how much access to hand out.

Claude Enterprise connectors let Claude reach those applications directly. The choice most organizations make is read-only access, scoped to the groups whose work lives in that system. For Tobias, the wiki connector goes to the library group and the drive connector to admissions. Where a connector offers a choice of depth, its write and delete tools are each set to Always allow, Needs approval, or Blocked, and blocking them holds it read-only.

The exception applies when a group's workflow clearly needs Claude writing into the system and the group's risk owner, the person accountable for that risk, is comfortable with it.